**Beginner here. My bot has a handful of tools that never really change, and I rebuild the list from my code on each call. What's the recommended pattern?**

Build it once. On Claude API models with preserved thinking (Claude Fable 5.2 and Claude Mythos 5.1, for example), earlier reasoning stays valid only if the `tools` you send match those recorded in each `thinking` block's `signature`. For a small fixed set:

1. Assemble the full `tools` array before the first request.
2. Set `defer_loading: true` on any tool that may not be ready, while leaving at least one tool non-deferred, because deferring all can get a 400.
3. Store the array exactly as sent.
4. Replay the stored array on every request, and never edit an entry.